`ZOOM_ACCOUNT_ID` is a `.env` key needed in Server-to-Server (S2S) OAuth mode, according to the REST API environment variables reference of the Zoom plugin for Claude in Anthropic's knowledge-work-plugins repository. Its use is the account token grant. The reference advises: "Use `ZOOM_ACCOUNT_ID` for server-to-server service integrations." The value appears in Zoom Marketplace, among the credentials of the Server-to-Server OAuth app.